**Can I rename a data source in the Anthropic Terraform provider if I ship a migration with it, the way people do for resources?**

No. The state-migration exception in REVIEW.md (anthropics/terraform-provider-anthropic) never covers data sources or the provider block, since they have no state to migrate. It applies to resources: a resource type may be renamed, or one of its attributes may change type, shape or name, when the same pull request migrates existing state. The aim is that a resource created with a provider built from the base branch still plans, applies and destroys with one built from the pull request's head. A changed attribute needs a schema `Version` bump plus a `StateUpgrader`, and a renamed resource type needs `MoveState`.